A novelist uses Claude mostly for her manuscript, and today she wants help planning her brother's house move as a one-off job. She would like Claude to approach it without drawing on what it remembers about her writing, and without adding moving logistics to what it remembers.

Claude Cowork, available on paid plans (Pro, Max, Ultra, Team, and Enterprise), has a control for this. She opens the "+" menu and turns off "Memory," then describes the task. The task then runs without using her memory and without adding to it, so one switch covers both directions. The order matters: "Memory" needs to be turned off before she starts the task, so she should check the "+" menu first and send the task description afterward.